Step 4, "Write the assessment", of the aia-generation skill tells Claude which format to use for an AI impact assessment (AIA). The skill belongs to the ai-governance-legal plugin in the GitHub repository anthropics/claude-for-legal. Claude is instructed to follow the seed structure captured in `~/.claude/plugins/config/claude-for-legal/ai-governance-legal/CLAUDE.md`, which is the format learned from the team's own seed impact assessment. The skill also carries a built-in default template, but that template applies only if no seed structure was captured.